An engineering consultancy is piloting the Claude for M365 add-ins on Amazon Bedrock. Its administrator, Leila, wants a few capabilities switched off for everybody at first, and different ones per team later.

The `disabled_features` configuration key turns off individual add-in features, each named by a short identifier called a slug. For one org-wide list, she sets it as a comma-separated manifest parameter:

```text
disabled_features=thumbs,skills.authoring
```

To vary it per user, she returns the key from a bootstrap endpoint, the service named by `bootstrap_url` that supplies configuration at load. There the value is a JSON array:

```json
["thumbs", "skills.authoring"]
```

A list returned by the bootstrap endpoint replaces the manifest's list. Leila also wonders whether a recently added slug could break an older deployment. Unknown slugs are ignored, so setting a slug from a newer add-in version on an older deployment is safe.